A one-question PHP script that calls the Claude API has three jobs: construct a client, send a user message, and pull the text out of the reply. In the Anthropic PHP SDK, the reply's `content` holds blocks, so the script searches it with `array_find` for an instance of `\Anthropic\Messages\TextBlock`.

```php
use Anthropic\Messages\Model;

$client = new Client();

$message = $client->messages->create(
    maxTokens: 1024,
    messages: [['role' => 'user', 'content' => 'Name three PHP array functions.']],
    model: Model::CLAUDE_OPUS_5_6,
);

$textBlock = array_find($message->content, static fn ($block): bool => $block instanceof \Anthropic\Messages\TextBlock);
echo $textBlock?->text;
```

The call that does the sending is `$client->messages->create()`.